**I've got the thread id for one advisor consultation. What's the Python call to see what it used and cost?**

Retrieve the thread, passing the session id along with it. This applies to Claude Managed Agents under the `managed-agents-2026-04-01` beta header, where each consultation of the advisor model runs as a separate thread:

```python
BETAS = ["managed-agents-2026-04-01"]
thread = client.beta.sessions.threads.retrieve(thread_id, session_id=session.id, betas=BETAS)

print(thread.usage.input_tokens, thread.usage.output_tokens)
print(thread.usage.list_cost.amount)
print(thread.agent.type, thread.agent.model, thread.status)
```

The first line prints the token counts. The second prints the cost at the advisor model's public list price as an integer string of cents, so "131" is $1.31. The last line identifies the thread: `agent.type` is `"advisor"`, `agent.model` names the advising model, and `status` reads `terminated` once the consultation is complete.